When a TRES Finance ledger balance and the on-chain balance disagree, a user can either plug the difference once or set up an automatic gap-fill rule. Plugging once calls the GraphQL mutation `createPlug`, while the rule is created by `createReconciliationGapFillRule`. These two options are the resolution actions of tres-recon-gaps, the reconciliation gap skill shipped in the TRES Finance plugin for Claude Code.